**My sliding-window history breaks preserved thinking on the Claude API, but I still have to bound context somehow. What are my choices?**

A window that drops old turns fails the prefix check, which needs the history before a replayed `thinking` block to be unchanged. Apart from on-demand compaction under the `compact-2026-09-04` beta, you have three options:

1. Use server-side compaction or context editing.
2. Use simple compaction: send a summary plus the new turn and replay nothing older.
3. Keep the window and give up the thinking in the turns you retain.

For the third, either strip that thinking in a deterministic, recorded way, or send `drop_block`, the `prefix_mismatch_behavior` mode that drops failing blocks. The two are equivalent in effect. Measure the result for your application.